The owner of an Enterprise organization at an advertising agency notices that staff switch between work and personal accounts in Claude Desktop on office computers. The agency has no device management tool.

She can turn on "Limit Claude Desktop to allowed organizations (shadow IT)" under "Security" in Organization settings > Organization and access. This control is in beta, for the Enterprise plan, and needs Claude Desktop 4.29.0 or later. After a member signs in to the organization in Claude Desktop on a computer, the app on that computer blocks personal accounts and other organizations she hasn't allowed, starting the next time it opens.

The block isn't permanent. It ends if a member doesn't use the organization on that computer for 30 days, and anyone using the computer can remove it. Blocking before anyone signs in requires the `forceLoginOrgUUID` policy key through MDM (mobile device management).